**Q: Compliance API in Claude for Government: `has_more` came back `true`. Do I ask for page 2?**

The API pages with opaque cursors, which are values you pass back exactly as received. Each response includes `first_id` and `last_id`. To continue from where the page left off, send the previous response's `last_id` as `after_id`:

```http
GET https://<claude-for-government-host>/gateway-api/v1/compliance/activities?after_id=<last_id>
x-api-key: <your-compliance-api-key>
```

To page in the other direction, send the previous response's `first_id` as `before_id`. A single request cannot combine `before_id` and `after_id`, so pick one. If you set `order` (`desc` or `asc`), send the same value with every page.